Git for Windows is recommended for Claude Code on native Windows because it lets Claude Code use the Bash tool. It is a recommendation rather than a requirement: when Git for Windows is absent, Claude Code uses PowerShell as its shell tool instead. WSL setups do not need Git for Windows. The download is at https://git-scm.com/downloads/win.